An accountant at a mid-sized distributor inherits a forecasting workbook from a colleague and worries that typing numbers into the wrong row will wipe out a formula. The 3-statement-model skill, part of the model-builder plugin in Anthropic's anthropics/financial-services GitHub repository, tells Claude to study a template's existing layout before populating it, so that data goes in the correct locations and formulas remain intact.

The row review has six parts. Claude locates the model title at the top of each tab, identifies the section headers and their visual separation, and finds the units row showing $ millions, %, x and the like. It notes the column headers that distinguish Actuals from Estimates, confirms period labels such as FY2024A and FY2025E, and identifies input cells versus formula cells, which are typically distinguished by font color.